Someone who wants TRES Finance balances for an earlier date has two reports to choose from: a reconstructed view from Asset Balances with Time Capsule (`HISTORICAL_BALANCE`), or a commit-based view from Asset Balances - Archives (`ARCHIVED_BALANCES`). One similarly named report cannot do the job. The tres-report-advisor skill, part of the TRES Finance plugin for Claude Code, warns that Time Capsule is not supported by Asset Balances V2, the current-balance report with the cleaner sharing layout.